Skills and MCP connectors add different things to a Claude plugin. Skills are instructions Claude follows when a task matches, such as your team's process for a weekly report. MCP connectors provide access to an external tool or data source. Both work in chat, Cowork and Claude Code, and so do a plugin's commands. The exception is a local connector, which runs a program on a machine and doesn't work in chat.